A new hire at a landscaping-estimate software company reads through the Claude API setup and finds an old arrangement with Anthropic, a newer set of terms, and a list of clients awaiting review. She asks whether any one of them is redundant.

Each does a separate job when end customers, the vendor's clients, apply to Anthropic for zero data retention (ZDR) on Covered Models. ZDR itself comes from the vendor's Legacy ZDR arrangement, held by the organization that serves end customers. The Platform Zero Data Retention terms, accepted by an admin in the Verification Portal, extend that ZDR to the Covered Models the terms cover. Anthropic's approval of each application then sets which end customers can use ZDR on those models. A landscaping firm that hasn't been approved therefore stays in the workspace with 30-day retention, even with the arrangement and terms both in place.